A file extension can serve as a trigger term for an Agent Skill, next to ordinary words for the same kind of content. Excel files, spreadsheets, tabular data and `.xlsx` files all mark situations where one Skill applies, so they follow "Use when". The Skill's abilities (analyzing spreadsheets, creating pivot tables, generating charts) come before them. Anthropic pairs the two this way in the example `description` for an Excel Analysis Skill: `description: Analyze Excel spreadsheets, create pivot tables, generate charts. Use when analyzing Excel files, spreadsheets, tabular data, or .xlsx files.`